Priya was given administrative control of her agency's Claude for Government deployment on Monday. She has been creating organizations all morning, but when she tries to ask Claude to draft a memo herself, she can't. Next to her name on the Admins page she sees the label **No organization**.

That label explains the problem. A tenant administrator, meaning someone on the list of people with access to the tenant admin portal, is not required to belong to an organization or to hold a seat, so Priya could manage the tenant without either. Using Claude is different: an administrator who is in no organization can't use Claude until joining one. Once Priya joins an organization, that restriction no longer applies to her.